A bicycle parts shop wants a chat assistant that answers compatibility questions from a catalog that changes daily. Nobody knows in advance which products a conversation will touch, and the first prototype dumps every loosely matching listing into the prompt.

Tool-based search in the Claude API fits this case. The developer defines a custom tool, for example `search_knowledge_base` with a `query` string. Claude calls it during the conversation, and the app answers with a `tool_result` made of `search_result` blocks, each holding text, a `source` and a `title` that Claude can cite. This method suits real-time searches and dynamic RAG (Retrieval-Augmented Generation) applications, where content is fetched as the need arises.

The tool should also be selective. Sending back only the most relevant results avoids context overflow, so the shop ranks its matches and returns the best few listings instead of everything the query touched.